**Reading a `content_block_location` object**

A `content_block_location` object locates a cited passage by block position in a custom content document, the Claude API document type made of text blocks that the developer supplies. It has no character offsets or page numbers.

```json
{
  "type": "content_block_location",
  "cited_text": "The exact text being cited",
  "document_index": 0,
  "document_title": "Document Title",
  "start_block_index": 0,
  "end_block_index": 1
}
```

The start index is 0-indexed, so 0 is the first block. The end index is exclusive, so this example covers that first block alone. The quotation in `cited_text` is not counted toward output tokens.